**The unencrypted address hiding in an environment variable**

A brewery-equipment supplier set up its quoting agent on an internal network and pointed both its login provider and its secret manager at `http://` addresses. Before upgrading from 0.17.0, an engineer fixes the configuration file but forgets an endpoint variable set elsewhere.

Self-hosted Claude Managed Agents 0.20.0 doesn't start with either kind of plain HTTP address when coming from 0.17.0 or earlier:

- An `issuer_url`, the address of the identity provider that issues sign-in tokens, must be moved to HTTPS if it starts with `http://`. Follow the platform's steps for moving an issuer to HTTPS.
- A secret manager address must use `https://`, and that includes variables such as `AWS_ENDPOINT_URL`.

Searching the settings files and the environment variables for `http://` ahead of the maintenance window catches both.